**Q: What's the difference between a file "uploaded" and "imported" in the Claude compliance feed, and what other file events are there?**

In the Compliance API's `GET /v1/compliance/activities` feed, `claude_file_uploaded` means a file was uploaded, while `claude_file_imported` means that Claude downloaded a file, or part of one, from a connector. The feed also includes `claude_file_deleted` for a deleted file, `claude_file_viewed` for a user viewing a file in Claude.ai, and `claude_file_access_failed` for a user being denied access to a file in Claude.ai. One type is narrower than its name suggests: `claude_file_text_extracted` applies when text was extracted from a file that a user added and that file had a Microsoft Purview sensitivity label. Exports have their own type, `claude_file_exported`.